**Stack info** and **Outputs**, two tabs in the AWS CloudFormation console, tell you whether a deploy with a changed `RoleDigest` touched someone else's stack during Enterprise Frontier Safeguards (beta) storage setup on Amazon S3. Open the stack whose deploy succeeded. When its **Created time** is earlier than your first deploy for this bucket, read `BucketName`. Another bucket's name means you leave the stack alone and run the **Connect storage** dialog's command for your bucket. Your own bucket's name means the deploy changed another bucket's stack: run nothing more, and contact your Anthropic account team at once.